**Q: If our public privacy policy gets revised after I set up the privacy-legal plugin, I have to refresh its profile myself, correct?**

Correct. The "Privacy policy commitments" section of the practice profile template, in Anthropic's claude-for-legal repository, carries a note that says: "If the policy changes, re-run setup or edit this section." It also states the URL or filename and the date of the extraction.

Five things extracted from the company's privacy policy are recorded there: the data categories the company says it collects, the purposes it states, its retention commitments, the third-party disclosures it names, and the user rights it offers (access, delete, port, correct, etc.). To re-run setup, use:

```
/privacy-legal:cold-start-interview --redo
```